Editors at a regional newspaper review fact-checking runs, each one a Claude Managed Agents session, in a TypeScript app. They often overshoot and want the earlier screen again. The developer's fix restarts the SDK loop from the top and skips items until it reaches the right spot.

Auto-pagination in the Anthropic SDKs is forward-only: the iterator follows the `next_page` cursor and never reverses. Going back is a manual step. Read `prev_page`, the cursor for the previous page, from the current response and send it as the `page` parameter of a new request:

```
GET /v1/sessions?page=<prev_page from the current response>
anthropic-beta: managed-agents-2026-04-01
```

The SDK adds that beta header automatically for `client.beta.sessions.*` calls. This works for the editors because `GET /v1/sessions` is currently the only Managed Agents endpoint that returns `prev_page`. Its value is `null` on the first page.